**Q: An OAuth credential in our vault went stale mid-run. Could the agent just archive it and create a fresh one on the spot? It runs in a `limited` cloud sandbox.**

Don't let it do that. In Claude Managed Agents (beta), an archived or deleted vault credential can never be used again, and archiving or deleting a whole vault has that effect on each credential inside it. The removal can go through from the sandbox, since the sandbox errors leave it alone with a key from the session's organization. Creating the replacement from a `limited` sandbox, however, can fail with any key, which would leave you with neither the old credential nor a new one. Make both calls from your own machine, CI or servers.